**Subtracting what is in, adding what is out**

A fast Claude API configuration can be wrong in two ways: it may carry a change it doesn't need, or lack one that would help. To test for the first, each kept change is switched off one time. To test for the second, each change that missed the combination trials, or that has never met the eval, is switched on one time. A measured latency search runs both kinds of trial in the same passes as the result itself, during its "remove each kept change once" stage.